Pulling out the points a person needs to know for a meeting is a job a phone widget can hand to Claude. Anthropic used that case on December 14, 2026 to illustrate a capability of the custom Home Screen widgets users make in the Claude app, then in beta on Pro, Max, and Ultra plans: beyond being created by Claude, a Claude widget is able to call on Claude as part of what it does.